"Could someone at Anthropic just browse through my analysis chats?" a postdoc in ecology asked after months of work in the Claude Science desktop app (standalone access ended December 16, 2026, and January 8, 2027 for Enterprise).

Human review of the app's model-call logs (the stored requests to Claude), published skills, or Compliance API transcripts requires a specific reason. Examples are reviewing content that automated safety systems flagged, responding to a security incident, or meeting a legal obligation. Review goes through a controlled path: access is restricted to personnel whose role requires it, and it is logged as the Data Processing Addendum describes. Content reviewed this way isn't used to train Claude models.

One category sits outside these rules. Feedback that a member chooses to send, such as safety feedback from a paused chat, is handled separately.